Unlocking data and expertise long trapped in disconnected systems was the goal behind a large pharmaceutical company's adoption of Claude, according to Anthropic's case study "Speeding up new medicine discovery." The company wanted its people, systems and institutional knowledge linked across every stage from early drug discovery to manufacturing quality and commercial operations. It had decades of research, clinical, manufacturing and commercial data to draw on. That company is Bristol Myers Squibb, known as BMS, among the largest drugmakers in the world.